**Years of loss notes, scattered everywhere**

Priya runs sales enablement at a software company. Each of her reps keeps a private cheat sheet on rival vendors, and the reasons deals were lost sit in hundreds of notes in the CRM (the customer relationship management system) that nobody has time to read.

Claude can turn this material into a battlecard library. A battlecard is a quick-reference sheet for selling against one competitor. Claude reads through hundreds of deal notes and identifies recurring themes in minutes. Priya asks it for a competitive dashboard covering several competitors, with an individual battlecard for each. Every card holds specific talk tracks (wording a rep can use), objection handling scripts and positioning strategies, drawn from her CRM and competitive intelligence sources. She adds her own strategic insight to refine the cards, which then live in one spot and reveal the larger patterns.